`scripts/build_wheel.py`, the build script of the Claude Agent SDK for Python, carries out four steps when it runs. It downloads the Claude Code CLI for the platform you are building on, bundles that CLI in the wheel, builds both the wheel and a source distribution, and finally checks the package with twine.

```bash
python scripts/build_wheel.py
```